**Q: Reviewing a Go pull request and I see `anthropic-workspace-id` set on the Claude client. What is it for, and does every client need it?**

That header names the workspace, and it is meant for API keys that are not scoped to one workspace. In the Claude API Go SDK it is set when the client is constructed, using `option.WithHeader`:

```go
client := anthropic.NewClient(option.WithHeader("anthropic-workspace-id", "wrkspc_..."))
```

The first argument is the header name, spelled exactly `anthropic-workspace-id`. The second is the workspace id, with `wrkspc_...` standing in for the real value. For your review, ask the author how the key is scoped: a key that isn't scoped to a single workspace is the case this line serves. The file also needs the `"github.com/anthropics/anthropic-sdk-go/v2/option"` import.